Vanta uses the Claude Compliance API to build an AI inventory inside its AI Governance product. The inventory is drawn from Claude Enterprise chats and from Claude Code and Cowork sessions. Compliance teams use it to monitor Claude usage and produce audit-ready reports against their policies and controls. The integration is in beta and is open only to select Vanta AI Governance customers who use Claude Enterprise. General availability is planned for January 2027.